Before replacing old messages with a summary, list what those messages configured. A tone rule in a mid-conversation `role: "system"` message stops applying, and so does an effort level set on an individual message. A tool introduced by `tool_addition` or withdrawn by `tool_removal` loses that change too, unless the summary block includes `tool_changes`. All three lapse on the Claude API request that adopts the `compaction` block from on-demand compaction (beta `compact-2026-09-04`), which is the first request to put the block in place of those messages.